Changing how one built-in tool behaves, or switching it off, means adding an entry that points at that tool. The entry's `name` carries the tool's name, for instance `bash`, and the same value may be repeated in `type`, though that field can be left out. In Claude Managed Agents (beta), such entries belong in the `configs` array of `agent_toolset_20260401`, called `Configs` in C# and Go.

```json
{
  "type": "agent_toolset_20260401",
  "configs": [{ "name": "bash", "enabled": false }]
}
```